After a migration from one Claude model to another, requests may run at a different level of effort although the model name was the only edit. The shift can go either way, a level up or a level down. It happens when the application never specified a level and relied on whatever the model applies by default, and Claude models do not all share one default. The setting involved is `effort`; a cost review checks whether it is unset and what each model does in that case.